Dreams in Claude Managed Agents, the research preview jobs on the Claude API that reorganize a memory store using past session transcripts, are not eligible for zero data retention (ZDR). There is one exception: self-hosted Managed Agents under Legacy ZDR. Sessions are stateful resources, and a session's transcript persists until the developer deletes it.